**`disableAutoUpdates` and macOS updates**

`disableAutoUpdates` is the setting that stops Claude Desktop updates, and where a configuration server is in use, that server must send the key too. It gained relevance with v7.37095.0 (2026-11-24), which changed macOS updates in third-party (3P) deployments to install with no administrator prompt for standard users. That behavior applied where Claude was installed from the PKG of that release or a later one.